**What counts as one "deployment" of self-hosted Claude Managed Agents, and how do I know when I need a second?**

A deployment is one or more servers, their database, and your sandboxes. Several servers can therefore belong to a single deployment.

You need another deployment for each trust level. This is a point where experience with self-hosted sandboxes can mislead you. The security model for that option, where Anthropic runs the service, suggests a separate workspace and environment for each trust boundary. On self-hosted Managed Agents, where you run the service as well, each trust level needs a deployment of its own. Two trust levels mean two deployments, each with its own servers, database, and sandboxes.